# How to run the modernize-brief step of the code-modernization plugin

The modernize-brief command belongs to the code-modernization plugin in Anthropic's `anthropics/claude-plugins-official` repository. It synthesizes everything in `analysis/$system/` into `analysis/$system/MODERNIZATION_BRIEF.md`. That Modernization Brief is the phased plan that a steering committee approves and the build commands execute against.

**1. Run the earlier steps.** The `assess`, `map` and `extract-rules` steps come first, because they produce the files the brief is built from. The command tells Claude to begin with `ASSESSMENT.md`, `topology.json` and the `.mmd` files beside it. `TOPOLOGY.html` is never read, since it is a viewer with the data minified inside. `BUSINESS_RULES.md` is needed too, unless the move is a same-technology uplift, which keeps the code and takes the recorded baseline as its Behavior Contract. When a required file is missing, Claude is instructed to say so and stop.

**2. Supply the arguments.**

```
argument-hint: <system> [target-stack]
```

Leaving the target stack blank makes the command use the one in `INTENT.md`; failing that, it recommends one from the assessment.

**3. Check your stated goal.** `/code-modernization:modernize` writes `INTENT.md`, and its goal becomes the plan's objective, never overridden with a guess. The goal also picks each phase's build command: `uplift` for a newer version of the same technology, `transform` for a rewrite in another technology, `reimagine` for a rebuild on a new architecture. With no `INTENT.md`, the assessment's pattern decides.

**4. Re-run only with a reason.** Regenerating is justified when an input is newer than the existing brief. If the brief is newer than every input and you run the command anyway, Claude is told to ask what changed. The brief's header notes the input timestamps.